Workload Identity Federation is how the back end of a Linked billing app proves who it is. Linked billing is the beta Claude Platform feature through which customers pay for a product's Claude usage from their own Claude organization. The back end presents short-lived tokens issued by the developer's own identity provider. When that provider isn't one of the listed identity providers, any OpenID Connect provider can be registered as a federation issuer.